# Help desk runbook: escalated claude.ai imports in Claude Desktop on 3P

This runbook is for administrators of Claude Desktop on third-party (3P) whose users can't finish a claude.ai import. The Claude CLI binary named below is the helper program that runs both conversations and claude.ai imports.

## Ticket: "Importing a claude.ai export needs a newer version of this app"

Only versions before 4.23118.0 show this text. An update or reinstall of the app isn't needed.

- **User's step:** close the wizard, send any message in a new conversation or task, wait for Claude's reply, and reopen the wizard. A slow reply is possible while the current binary downloads.
- **Your step if it persists:** follow the "Workspace or Claude CLI fails to download" troubleshooting steps. Don't remove the earlier version of the binary, because the user's conversations run on it until the download succeeds.

## Ticket: "The import can’t start until a one-time download finishes"

- **User's step:** wait a few minutes and run the import again.
- **Your step if it comes back:** follow "Workspace or Claude CLI fails to download", and leave any earlier version of the binary where it is.

## Ticket: failure with a code, such as `IMPORTER_EXIT`, after a retry

- **User's step:** before quitting the app, go to **Help > Troubleshooting > Generate Diagnostic Report**, click **Export to file**, and review what the report contains.
- **What you receive:** the report's `.zip` file, plus the code if the wizard shows one.
- **Your step:** you can pass both to your Anthropic representative.